**Which events tell me what a dynamic workflow run is doing in a Claude Managed Agents multiagent session?**

Seven event types cover a run's life, and every one has a `workflow_run_id` field:

- `workflow_run.created`
- `workflow_run.status_running`
- `workflow_run.status_idle`
- `workflow_run.status_ended`
- `workflow_run.error`
- `workflow_run.phase_started`
- `workflow_run.phase_ended`

A dynamic workflow run, which the session's agent starts for work with many pieces, is visible to you through these events. You don't see the workflow itself or the agent's calls that start and manage runs. The events arrive on the primary thread's stream, and listing the session's events returns them too. They have no webhooks. Group them by `workflow_run_id`, and allow for `null` on `workflow_run.error` when no run was created. Managed Agents is in beta (`managed-agents-2026-04-01`).